**I thought touching anything on the Python tool runner mid-loop turns off its automatic history. Is there a way to adjust a request setting without that?**

Yes, use `set_messages_params()`. In the beta tool runner of Claude's Python SDK, this method changes request parameters such as `max_tokens` without taking over message history, so the runner still appends the assistant message and tool result on its own:

```python
for message in runner:
    runner.set_messages_params(lambda params: {**params, "max_tokens": 2048})
```

The lambda receives the current parameters and returns the updated set. The Python call that does hand history over to you is `append_messages()`. Don't carry this habit into TypeScript, where `setMessagesParams()` marks state as self-managed and drops that iteration's assistant message and tool result.